The trajectory viewer is a Streamlit app in Anthropic's computer-use-best-practices quickstart (claude-quickstarts repository) for looking back at recorded agent runs:

```bash
python -m streamlit run dev_ui/trajectory_viewer/app.py
```

It opens a browser tab whose sidebar lists every run, newest first. The main pane shows the selected run as a chat transcript: user messages, collapsible assistant thinking, assistant text, each tool call as a code block, and each tool result with its text output and inline screenshot. The README calls it "the easiest way to inspect what the model actually saw and decided after the fact."